A sourcing manager notices that one shop's piece price runs higher than the rest. A line in its letter explains that fixture costs are folded into every piece, while the other shops charged for them separately. He is unsure whether the numbers can be read side by side.

The supplier-bid contract in Anthropic's claude-for-manufacturing plugin records this on the bid with a field saying that tooling cost is included in the unit price:

```yaml
tooling_in_unit_price: true
```

When the value is true, the comparison built by the `supplier-quote-request` skill shows it and flags the bid. The contract gives the reason directly: that bid's piece price is not comparable to the price on a bid that quotes tooling separately. The flag tells the manager that the two piece prices cover different things before he weighs one against the other.